Two people who tag Claude in the same Slack channel get the same reach into external systems, whoever they are. The reason is that access is configured for the channel, and Claude Tag's connectors sign in the agent through admin-provisioned service accounts instead of signing in a person. Claude therefore doesn't act as the requester. Claude Tag calls this agent identity. Personal connectors are the addition: once you allow it, Claude may use yours in the channel for your own tasks.